**We're on Enterprise with custom roles, and I want to bring my claude.ai/design project into Claude. Are there permissions I need first?**

Yes, two of them. A standalone Claude Design project becomes an artifact when it moves to Claude, so on Team and Enterprise plans artifacts must be turned on for your organization. Because you're on an Enterprise plan with custom roles, your own role needs artifacts too; the organization-wide setting alone isn't enough. Have both in place in time to move the project before the standalone site closes on December 14, 2026.